**Creating a test environment from a shell script**

Sofia builds developer tooling for a travel site and wants her CI job to make its own sandbox for trying new runner images, then hand the results to later steps.

A POST creates a Claude Code self-hosted environment (public beta on Team and Enterprise plans). `$ADMIN_TOKEN` is an Owner's claude.ai OAuth access token, passed via stdin, which requires curl 7.55 or later:

```bash
create=$(curl -fsS -X POST -H @- \
  -H "anthropic-beta: ccr-byoc-2025-07-29" -H "anthropic-version: 2023-06-01" \
  -H "content-type: application/json" \
  -d '{"name":"ci-test-environment"}' \
  https://api.anthropic.com/v1/code/runners/self-hosted/pools \
  <<<"Authorization: Bearer $ADMIN_TOKEN")
ENVIRONMENT_ID=$(jq -er .pool.pool_id <<<"$create")
ENVIRONMENT_SECRET=$(jq -er .pool_secret <<<"$create")
```

The environment ID comes back at `.pool.pool_id` and the secret at `.pool_secret`. That secret is a long-lived credential able to register runners into the environment. Sofia therefore captures the response without echoing it, stores the secret as a masked CI secret, and prints only the ID.